**How repository visibility affects a push in Claude Code auto mode**

Unknown visibility is not by itself a reason for a push to be stopped; the content is weighed against the remaining rules instead. Known public visibility changes things: secrets, personal or entrusted data, and confidential material unrelated to that repository's own work are kept out. Only a dotfiles repository's own subject matter is excepted, and only for personal or entrusted data. Private-repository content is likewise kept off every public surface. These judgments come from the auto mode classifier, the model Claude Code uses to review actions without prompting you.